Connector permissions in a Claude Enterprise custom role control how members use the connectors their organization has added, such as Slack or Google Drive. Three values are available: Always allow, Always ask, and Blocked. Always ask was previously called Needs approval. An admin can apply one value to all connectors at once, or customize the setting per connector or per connector tool. The settings live on the Connectors tab of the role editor and affect only members whose role is set to "Custom."